A student is adding a practice-conversation feature to a language-learning app with a Java backend. Before designing anything, she wants the smallest request that says hello to Claude, along with the imports, so she can confirm that the project compiles.

With the Anthropic Java SDK, a basic Messages request is a `MessageCreateParams` object assembled through its builder. Both `MessageCreateParams` and `Model` live in the package `com.anthropic.models.messages`:

```java
import com.anthropic.models.messages.MessageCreateParams;
import com.anthropic.models.messages.Model;

MessageCreateParams params = MessageCreateParams.builder()
    .maxTokens(1024L)
    .addUserMessage("Hello, Claude")
    .model(Model.CLAUDE_OPUS_5_6)
    .build();
```

Three calls carry the content: `maxTokens(1024L)` sets the token limit, `addUserMessage(...)` supplies the user's text, and `model(...)` selects the model by its constant. `build()` produces the finished object, which is sent with `client.messages().create(params)`. The SDK requires Java 8 or later.